**Q: For a cash flow report from the Small Business plugin, I figured the top of the page is up to each skill, so I could open with a big banner image. True?**

No. Under the artifact style guide of Anthropic's Small Business plugin, every artifact (the HTML page a skill produces) opens the same way, with no hero and no illustration. The `.page-header` carries three things: the business name, the page's job in one line, and when the page was generated. If no business name is known yet, the plugin name takes its place.

```html
<header class="page-header">
  <div class="brand-mark">RM</div>
  <div>
    <h1>Cash Flow Snapshot</h1>
    <p class="meta">Ridgeline Mechanical · Generated Aug 21, 2026</p>
  </div>
</header>
```

In this example, "Cash Flow Snapshot" states the job, and the meta line holds the business name and date.